**Why a Claude Code launch exits, or a background session has no advisor**

The same advisor problem has two outcomes in Claude Code. An ordinary launch stops with an error, while a background session starts anyway with no advisor, the second model Claude would consult for guidance. The triggers are identical: a main model that doesn't support the advisor, a requested model such as Haiku 4.5 that can't serve as one, a model excluded by an `availableModels` allowlist, or a request for Fable before a required usage-credits consent is accepted. These launch checks belong to the `--advisor` flag of the deprecated advisor tool, as in:

```bash
claude --advisor fable
```